**I clicked the show-logs option in Claude Desktop's Help menu because someone asked for my SSH logs. Where did they go, and can I just forward them as they are?**

Check your Downloads folder. Selecting the show-logs item under **Help > Troubleshooting** makes Claude Desktop save a zip file of its logs there. The item is called **Show Logs in Finder** on macOS, **Show Logs in File Explorer** on Windows, and **Show Logs in File Manager** on Linux. Don't forward the zip unread. The logs can contain names and other details from your environment, so look through the files first and send them afterward.